Before replacing a hand-written "please summarize our chat" prompt, the maintainer of an open-source journaling companion must confirm which entries in the app's model picker can use a built-in method. The app calls the Messages API on the Claude API.

The built-in method is on-demand compaction: a request with `"compaction": {"type": "summarize"}` and the `compact-2026-09-04` header returns a signed summary block in place of a reply. It is in beta and limited to select models. On the Claude API these are:

- Claude Fable 5.2, 5.1 and 5
- Claude Mythos 5.2, 5.1 and 5, and Claude Mythos Preview
- Claude Opus 5.6, 5.5, 5, 4.8, 4.7 and 4.6
- Claude Sonnet 5.6, 5.5, 5 and 4.6
- Claude Haiku 5.5

The maintainer can enable it for those entries. Amazon Bedrock and Claude Platform on AWS have their own lists.